A clinical trial investigator needs to confirm that Medicare covers a procedure used in a research protocol. A market access or medical affairs team is mapping the coverage landscape for a treatment. A policy researcher wants to see how Local Coverage Determinations (LCDs) vary between regions and how national decisions progress. A supplier of durable medical equipment such as CPAP devices, oxygen systems or wheelchairs needs the LCD for a particular geographic region. Each of these people can work in Claude with the CMS Coverage connector, which is limited to Medicare Part B.